**I dragged the wrong PDF into the Claude pane in Word and closed it without hitting send. Nothing got uploaded, right?**

It probably did. With a Claude account sign-in, Claude for M365 uploads a file to Anthropic, using your Claude sign-in, at the moment you attach it, before any message is sent. The exception is when code execution is off: if your organization's Claude settings turn off "Code execution and file creation", or the add-in can't read those settings, no upload happens. An uploaded file expires 28 days after the add-in uploads it. If Anthropic does not accept an expiry for your organization, the add-in uploads the file with no expiry at all. The add-in never deletes uploaded files itself.